**Q: My frontend doesn't build into `dist/`. I assume `deploy-preview.yml` in the long-horizon coding agent demo picks up whatever folder the build makes?**

It does not. In `anthropics/riv2025-long-horizon-coding-agent-demo`, the workflow `deploy-preview.yml` expects a `dist/` folder from the frontend build. The repository's `BUILD_PLAN_TEMPLATE.md`, its template for a project's `BUILD_PLAN.md`, says that if your build output differs, you update the find pattern in that workflow. The template describes two deploy workflows with separate jobs. `deploy-preview.yml` deploys the frontend to S3 + CloudFront, while `deploy-infrastructure.yml` runs `cdk deploy` for the backend resources. The template's own example of a matching frontend build is "npm run build in frontend/ produces dist/".